**A friendly tool label is not proof of what the tool does**

Marguerite runs IT for a small architecture firm. While reviewing a Model Context Protocol (MCP) server that a designer wants to connect, she sees a tool labelled "View Floor Plans" and marked as read-only. She wonders whether those labels settle the question.

They do not. The label and the marking come from `ToolAnnotations`, the extra descriptive properties that a server can place in a tool's `annotations` field. Under MCP specification version 2026-07-28, every property in `ToolAnnotations` is a hint. None is guaranteed to give a faithful description of the tool's behavior, and that includes purely descriptive properties such as `title`.

So `"title": "View Floor Plans"` and `"readOnlyHint": true` show only what the server claims. If the server is untrusted, clients should never make tool use decisions based on those values.